GoMarble's plugin for Claude can act on ad campaigns as well as analyze them, according to its Claude marketplace listing. The listing says that it can cut wasted spend, shift budget, and launch and edit Meta and Google campaigns. A condition applies to these actions: changes are proposed first and are applied only after the user approves them.